Luis automates build cleanups with an agent on the Claude Agent SDK. He wants Claude to keep running shell commands but never `rm`. His first attempt blocked the shell by name, and Claude lost the tool altogether.

The disallowed tools option works on two layers, depending on how an entry is written. A bare built-in name such as `"Bash"` acts on availability and removes the tool from Claude's context, which is what happened to Luis. A scoped rule such as `"Bash(rm *)"` acts on permission. It leaves the tool in context and denies the calls that match it as written.

```typescript
options: {
  disallowedTools: ["Bash(rm *)"]
}
```

This TypeScript setting keeps `Bash` visible to Claude while denying matching calls. The option is spelled `disallowed_tools` in Python. Because the rule denies calls that match it as written, Luis should compare its wording with the commands he intends to stop.